Ines, an engineer on her company's Team plan, has added several extras to Claude Code over the past month. Her consumption has gone up, and her plan was to disable the extras one by one until she found the culprit.

The `/usage` command is the first place to look instead. She runs it in the session:

```
/usage
```

On Pro, Max, Ultra, Team, and Enterprise plans, it breaks usage down by skill, subagent, plugin, and MCP server, so Ines can see which addition is responsible.

It also flags costly patterns once one of them passes 10% of her usage. Long context is one such pattern. Frequent misses of the prompt cache, which discounts re-reading old context while it is warm, are another.